**Q: Our approval process for new software usually drags on. Does Anthropic say Claude can get through it faster, and on what grounds?**

Anthropic's argument rests on how Claude for Government is delivered. The product comes through a FedRAMP High authorized environment, FedRAMP being the U.S. federal authorization program for cloud services. Because of that, Anthropic says, agencies build on an assessed package instead of starting from zero. Its claim on timing is that "Capabilities reach the mission in weeks, not years." That is Anthropic's own statement about its product. Claude for Government is also not the only route: Anthropic says Claude is available to government through Amazon Bedrock and Google Cloud Vertex AI as well.